**Stop executing, keep answering**

After a desktop action fails under the Claude API's computer use toolset (`computer_toolset_20260801`), your code quits running actions but keeps producing replies. The number of `tool_result` blocks matches the number of computer `tool_use` blocks in the response, so the loop continues to the end instead of breaking out. A Boolean named `failed`, `False` at first, makes the switch. In this Python loop body, `result` is the reply under construction and `handle_computer_action` is your dispatcher:

```python
if failed:
    result["content"] = "Not executed: an earlier computer action in this turn failed."
    result["is_error"] = True
else:
    try:
        result["content"] = handle_computer_action(block.name, block.input)
    except Exception as err:
        result["content"] = f"Error: {err}"
        result["is_error"] = True
        failed = True
tool_results.append(result)
```